`versions.md`, the version-pins file of the mcp-server-dev plugin in Anthropic's claude-plugins-official GitHub repository, checks the MCPB manifest schema with one command:

```bash
# MCPB schema
curl -sI https://raw.githubusercontent.com/anthropics/mcpb/main/schemas/mcpb-manifest-v0.4.schema.json | head -1
```

Here `curl -sI` fetches the headers of the v0.4 schema file on the main branch of `anthropics/mcpb`, and `head -1` prints only the first line of them.